**Does turning my PR Steward option to Off affect only one repository?**

*I want cloud-session auto-fix on my future pull requests in our backend repo. I figure I set my PR Steward option to Off there, and my other repos carry on as before. Right?*

The first half is right, but the second isn't. Setting your own PR Steward option to **Off** is how you free your later pull requests for auto-fix in Claude Code cloud sessions, since the **Auto-fix** toggle is unavailable where PR Steward works on your pull requests. That option covers your pull requests in every repository, though, so it reaches beyond the backend repo. It also doesn't release a pull request that PR Steward is already watching. Stop PR Steward there separately.